To work out how long the requests and responses of an asynchronous Claude job stay in storage, take the moment the job was created and count forward at most 29 days. A large-scale evaluation that finishes in 30 minutes and one that needs most of the 24-hour processing window follow the same rule, since the clock runs from `created_at` and ignores `ended_at`. This limit applies to batch processing with the Message Batches API.